**Reference session stores in the Claude Agent SDK for Python**

`SessionStore` is the protocol through which the Claude Agent SDK for Python (`claude-agent-sdk`) mirrors a session's transcript to storage. The default store is in memory. The SDK's repository also holds three reference adapters, for S3, Redis and Postgres, under `examples/session_stores/`. They are reference implementations for interface validation: they are not packaged, and they are not maintained as production code. Using one takes three steps: copy it into your project, install the backend client yourself, and validate the copy with `run_session_store_conformance`.

The adapters sit in `examples/` and not in `src/` so that the SDK package stays free of heavyweight optional dependencies. The SDK's test suite imports and exercises them to prove that the protocol generalizes beyond the in-memory default, and each one passes the full 13-contract conformance suite.

The conformance harness ships with the SDK and works for a copied adapter or a new one:

```python
import pytest
from claude_agent_sdk.testing import run_session_store_conformance

@pytest.mark.anyio
async def test_my_store_conformance():
    await run_session_store_conformance(lambda: MyStore(...))
```

A passing run proves correctness, not resilience. Load-test the adapter at your expected throughput before it goes to production.

The repository's own tests for the three adapters need the optional `[examples]` dependency group:

```bash
pip install -e '.[dev,examples]'
pytest tests/test_example_s3_session_store.py \
       tests/test_example_redis_session_store.py \
       tests/test_example_postgres_session_store.py -v
```

These tests use `importorskip`, so they skip when the group is missing. S3 has an in-process mock in `moto` and Redis has one in `fakeredis`, while Postgres is live-only. The live end-to-end suites for all three backends skip unless the corresponding `SESSION_STORE_*` environment variables are set.